A game studio's build engineer, Tomasz, watches his Claude-based agent kick off a long build and then do nothing until the build returns, even though the task has several unrelated parts left. He wants to know whether one slow step has to block everything behind it.

It does not have to when the agent uses async tools, which Anthropic launched on December 9, 2026 for Claude Opus 4.8 and newer models. Their purpose is that waiting for one tool no longer holds up the rest of a task. Claude can keep working while something like a build or a test run finishes. Tomasz's application would tell Claude that the build's result is coming later, and Claude could then turn to the other parts of the job in the meantime.